A catering-quote tool gives its biggest client, a stadium operator, a dedicated workspace. A code comment reading "remember the customer ID here" is all that stops unlabeled requests, and the developer wants something enforced.

Claude Platform can bind the workspace to the client's user profile, the record whose `uprof_` ID attributes traffic to one end customer. Set `user_profile_id` in Create Workspace or Update Workspace to attach it. From then on, every inference request through that workspace must carry that ID, and the API rejects any request that sends a different one or none. The application still has to send the `anthropic-user-profile-id` header itself.

Consider the cost before attaching. If the stadium contract ends and the team wants to delete the user profile, the workspace must be archived first, and archiving can't be undone.